Something odd is happening an hour into Ingrid's Claude Code session, and she wants logs to attach to a bug report. She looks for the debug logs she remembers from earlier versions and finds nothing written for this session. Restarting would throw away the state in which the problem shows up.

She doesn't have to restart. Claude Code 2.1.71, released on March 7, 2026, updated the `/debug` command to toggle debug logging on in the middle of a session. The reason for the change was that debug logs are no longer written by default, which also explains the missing files. Ingrid types the command in the running session:

```
/debug
```

With logging on, she can repeat the action that misbehaves so that it gets recorded.